**What falls under "security and monitoring" when people talk about restricted Admin API calls?**

Three areas of a Claude Console organization, all under `/v1/organizations`. `POST /ip_allowlist` replaces the IP allowlist, `POST /compliance_settings` turns the Compliance API on or off, and these requests manage OpenTelemetry destinations:

```
POST   /telemetry_destinations                                             add
POST   /telemetry_destinations/{destination_id}                            change
DELETE /telemetry_destinations/{destination_id}                            delete
POST   /telemetry_destinations/{destination_id}/test                       test
POST   /telemetry_destinations/{destination_id}/workspaces/{workspace_id}  add a workspace
DELETE /telemetry_destinations/{destination_id}/workspaces/{workspace_id}  remove a workspace
```

These are sensitive actions because they affect how the organization is protected or monitored, and that includes the test call. By default, each one needs an access token with the `org:admin` scope instead of an API key.